**Comparing three email and signup skills in Shopify Sales & CRO Skills - Automations.app**

Shopify Sales & CRO Skills - Automations.app, a plugin for Claude (CRO is conversion rate optimization), includes three skills that deal with collecting signups and emailing shoppers. Its marketplace listing describes each with a different output and a different anchor in the store.

| Skill | Output | Tailored or tied to |
|---|---|---|
| `shopify-embedded-forms` | An improved or newly drafted embedded signup form | A verified Shopify storefront page |
| `shopify-email-automations` | A plan for email flows | The merchant's storefront URL and consent rules |
| `shopify-email-campaigns` | Drafts of permission-based email campaigns | A specific Shopify product, collection or storefront URL |

The forms skill concerns the point of signup. Its uses are form placement, field reduction, opt-in copy, accessibility and measuring signup quality.

Flows are the job of the automations skill, which plans four kinds: welcome, cart or checkout recovery, post-purchase and win-back. For these flows it handles elements such as triggers, eligibility, delays, exits and copy.

Campaigns from the third skill are either promotional or aimed at repeat purchases. Launches, seasonal offers, segments, offers and copy are among its listed uses.

The two email skills overlap on copy but differ in what they build. A cart recovery sequence with a trigger and delays belongs to `shopify-email-automations`, while an email announcing a product launch belongs to `shopify-email-campaigns`.